**Q: Our CEO says she likes AI, but there are a dozen other things on her plate. How would Anthropic's retail readiness matrix rate our leadership?**

That description matches the middle level of the executive commitment dimension. In the readiness matrix of Anthropic's Enterprise AI Transformation Guide for Retail, a CEO who is interested but has competing priorities earns a 3 or 4, the "Growing capability" level. The bottom level, "Building foundation" (1-2), describes an organization where AI is viewed as an IT project. Reaching "Transformation ready" (5-6) takes a CEO who is championing AI and a multi-year commitment.